Graham owns a coffee roastery in Canada and has finished his books near quarter end. A friend in Ohio was offered tax help at this point, and he wasn't.

Step 9 of month-end-prep, a skill in Anthropic's Small Business plugin, explains it. Claude is told to say in one line what closed and what is still open, then offer the most relevant next step plus at most two others:

- "Cash forecast" runs `cash-flow-snapshot` off the freshly closed numbers.
- "Build me a report" runs `report-builder` to publish and distribute the close packet.
- "Taxes" runs `/tax-prep` when quarter or year end is near.

The tax offer appears only when the business context says Country is US, because that chain's tax math is US federal. Three offers is the maximum, and one the owner declined that session is never repeated.